**Q: If I connect an MCP server to a Claude Managed Agents agent, does my app have to relay every tool call to it?**

It doesn't. MCP tools in Managed Agents are run by Anthropic's orchestration layer, so your application is not the one handling those calls. Handling the call and returning a result yourself is the pattern for custom tools, which are a separate tool type.

The MCP tool type is `mcp_toolset`. It gives the agent the capabilities that connected MCP servers expose. Access is granted server by server through the toolset, so you decide which of the connected servers the agent may use.